**How to get Claude to write and play sheet music with the Play Sheet Music plugin**

Someone who wants Claude to produce a piece of notated music and also play it can look to Play Sheet Music, one of the plugins in the Claude marketplace on claude.com. According to its listing, the plugin lets a user ask Claude to generate sheet music and play it, with a visual component included.

1. Open the plugin's marketplace page at `https://claude.com/marketplace/plugins/play-sheet-music`.
2. Read the description to check that it fits the need. It says: "Ask Claude to generate and play some sheet music for you with a visual component."
3. Select "Add to Claude." The link opens in a new tab.
4. Ask Claude to generate some sheet music and play it.

The fit is easiest to judge by comparing a goal against the listing's wording. A person who wants new sheet music matches the word "generate." A person who wants that music played matches the word "play." A person who wants something on view alongside it matches the phrase "with a visual component." Play Sheet Music is described as covering all three together, in response to a request that the user makes to Claude.